# Questions and answers: monitoring Claude Code auto mode classifier traffic

**Who sees the notice about classifier charges?**
Claude Code's auto mode checks actions with a classifier. When the server's checks don't reach a session, Claude Code makes its own classifier requests and shows a notice saying the session isn't eligible for the change that stops charging for them. Users on a Pro, Max, Ultra, or Team plan never get that notice.

**How does an admin chart those requests from OpenTelemetry metrics?**
In the cost and token metrics, keep the data whose `query_source` attribute is `"auxiliary"` and group it by the `model` attribute. The classifier's model is Claude Sonnet 5 by default. These totals include the requests on v2.1.326 and later, for credentials such as an API key, cloud account, or Enterprise `/login` sign-in.

**Is that chart an exact measure of classifier usage?**
It can overstate it, since other `"auxiliary"` usage of the classifier's model is counted alongside.

**Can individual requests be listed?**
Yes, through `api_request` events rather than metrics. Filter those events for a `query_source` of `"auto_mode"`.

**What does the event filter require, and what else does it return?**
It requires Claude Code v2.1.349 or later. The list can also contain other auto mode checks, so not every event is necessarily one of Claude Code's own classifier requests.

**Which value belongs to which signal?**
Use `"auxiliary"` for the cost and token metrics and `"auto_mode"` for `api_request` events. Both are values of `query_source`.